A direct sign-in attempt at Anthropic's application site gets an airline's developer nowhere. Her crew-briefing tool runs on Claude Models on Google Cloud (Anthropic managed), and she wants to apply for Enterprise Frontier Safeguards (EFS, in beta).

On that platform, and on Claude Platform on AWS, the Verification Portal accepts sign-in only from the Claude Console. The path is:

1. Go to the Console's Grants or Programs page (https://platform.claude.com/settings/grants) and click **Open Verification Portal**.
2. Sign in, find the **Enterprise Frontier Safeguards** card and click **Apply**.
3. Click **Start application** and follow the prompts.

Review can take several weeks. Anthropic sends the decision by email, but on these two platforms the message might not arrive, so she shouldn't rely on her inbox alone and should check the portal as well.